**Ten minutes of waiting on a stuck Claude call is too much for our Rust web service. Where do I lower that, globally and for one call?**

Ten minutes is the default request timeout in the Anthropic Rust SDK (beta), and `timeout()` changes it. The method takes a `Duration`, and its scope depends on where you call it. On `ClientBuilder`, it becomes the default for all requests from that client. Chained onto a call before `.await`, it covers that request only:

```rust
let client = ClientBuilder::from_env()
    .timeout(Duration::from_mins(1))
    .build()?;

let message = client
    .messages()
    .create(params)
    .timeout(Duration::from_secs(20))
    .await?;
```

This client uses a one-minute timeout in general and 20 seconds for the `create()` call shown. Timeouts are also among the errors that the SDK retries by default, up to two times.